Cache diagnostics is a Claude API feature that locates a prompt cache-breaker without payload logging. Include a `diagnostics` object on every request. On the first request, set `previous_message_id` to null:

```json
"diagnostics": {"previous_message_id": null}
```

On later requests, set it to the previous response's `id`. The response's own `diagnostics` object names where the two requests diverged. Availability depends on the platform; where the feature is missing, fall back to diffing request payloads.